The 10x Genomics extension is installed by an individual user from inside the Claude Desktop App, which must be downloaded first. The steps are:

1. Navigate to Settings > Extensions.
2. Click "Browse extensions".
3. Click "10x Genomics".
4. Click "Install".
5. Follow the instructions to authenticate with a 10x Cloud Analysis account.

The extension lets Claude run single cell genomics workflows on the 10x Cloud Analysis platform.